The synthesis step of the competitive-analysis skill in Anthropic's anthropics/financial-services repository has three required elements: durable advantages that are hard to replicate, mapped to moat categories; structural vulnerabilities that are hard to fix; and current state versus trajectory. Investment contexts add a scenario table, skipped if Phase 1 scoping (the opening questions to the user) said no. The skill's sample table reads:

```
| Scenario | Probability | Key driver |
|---|---|---|
| Bull | 30% | Market share gains, margin expansion |
| Base | 50% | Current trajectory continues |
| Bear | 20% | Competitive pressure, margin compression |
```